Nobody is required to verify the Access Transparency transparency log (beta, Compliance API), because Anthropic maintains it for an enabled organization either way. An organization that chooses to check the log for itself does not have to begin with blank code: Anthropic publishes a verifier as open source. That verifier checks inclusion proofs for served events and can make the log prove that it still extends an archived checkpoint, which is an earlier signed statement about the log's contents. Its name is `axt-verify`, and the source lives at https://github.com/anthropics/axt-verify.